**What to have ready before connecting Claude Code to Amazon Bedrock**

Someone who already has a way to obtain AWS credentials does not have to install the AWS CLI, since that tool matters only when no other credential mechanism exists. Three other things cannot be skipped. The AWS account must have Amazon Bedrock access turned on, the desired Claude models, such as Claude Sonnet 4.6, must be accessible in Amazon Bedrock, and the IAM permissions must be appropriate. Together these make up the prerequisites for configuring Claude Code with Amazon Bedrock.